Getting rid of one outdated note in a Claude Managed Agents (beta) memory store takes the store's ID and the note's `mem_...` ID. The note is a memory, an individual text document in the store. A developer may also pass `expected_content_sha256`, though it isn't required. The request is a `DELETE`, it uses the beta header `agent-memory-2026-07-22`, and the operation is named DeleteMemory:

```http
DELETE /v1/memory_stores/{memory_store_id}/memories/{memory_id}
```